# Review notes: a draft Allowed link URIs list for a Claude directory connector

A developer is preparing a Connectors Directory listing for a connector with an MCP App, an app embedded in Claude. The **Allowed link URIs** field of that listing, filled in at submission or when the listing is updated, names the destinations that the app's `ui/open-link` requests may open without Claude's confirmation modal. The draft reads:

```text
example.com
http://docs.example.com
example-app:
mailto
intent
```

**`example.com`**: This is a bare hostname, so it is ignored. Each entry has to be either an HTTPS origin or a custom URI scheme. Write `https://example.com`.

**`http://docs.example.com`**: Origins that start with `http://` are ignored too, as are malformed values. Change it to `https://docs.example.com`.

**`example-app:`**: Keep it, provided your application registers and owns this scheme. The trailing colon is optional, since `example-app` and `example-app:` both match any URL with the scheme `example-app:`. Such URLs are usually deep links into your native mobile or desktop app. Be aware that Claude Desktop doesn't open these links.

**`mailto` and `intent`**: Remove both. An entry naming a generic, browser-internal or platform-reserved scheme is rejected. The same applies to `http`, `https`, `file`, `data`, `javascript`, `blob`, `tel`, `sms`, `android-app`, browser-extension schemes, and Windows shell schemes such as `search-ms` and `shell`.

The corrected list:

```text
https://example.com
https://docs.example.com
example-app:
```